Comparing options for an internal research agent, an IT manager at a publishing house asks three practical questions. Does the agent wait for a machine to boot before thinking? Can the code it writes sit near her access tokens? Could she retrace a run afterward?

Claude Managed Agents addresses all three through one design decision: the harness that calls Claude runs separately from the sandbox where code executes. Because of that separation, Claude can start reasoning before any container exists. The sandbox stays far away from the user's credentials. A whole run can be reconstructed from its session at any point, since the session is an append-only log of every model call, tool call and result. Anthropic calls the arrangement decoupling "the brain from the hands."